Someone using Marta's hiking assistant asks for a distance in furlongs, a unit her lookup table lacks. Her function currently returns the sentence "no match" in the same shape as a good answer, with nothing marking it as a failure.

Her function is a custom tool handler in the TypeScript Claude Agent SDK, meaning the code that runs when Claude calls the tool. For input it can't handle, the handler should return a text block explaining the problem and set `isError: true` beside the `content` array:

```typescript
if (!fn) {
  return {
    content: [
      { type: "text", text: `Unsupported conversion: ${args.from_unit} to ${args.to_unit}` }
    ],
    isError: true
  };
}
```

Here `fn` is the conversion function looked up for the requested pair of units. With the flag set, Claude can tell the hiker what went wrong instead of treating the failure as a normal result. A Python handler uses the key `is_error`.